# Worked example: one year on an annual Claude Team plan

This example follows a company through an annual Claude Team plan subscription. The figures are US prices without taxes. Pricing, currency and tax handling vary by region, so a customer should check claude.ai/upgrade for current pricing in their location. Anthropic can also change prices and plans at its discretion.

**January 1: the subscription starts.** The company has 10 Standard seats and pays for the full year on the start date.

$20 × 10 seats × 12 months = **$2,400**

**April 1: five seats move from Standard to Premium.** A seat upgrade is charged immediately, and the amount is prorated, meaning that it covers only the part of the billing period that is still ahead. On April 1, 275 days of the subscription year remain. The calculation has two steps:

1. Full-year cost of the upgrades: $80 × 5 seats × 12 months = $4,800
2. Share of the year left: $4,800 × (275 ÷ 365) = **$3,616.44**

The payment method is charged $3,616.44 on April 1, and that payment covers the five upgrades through the end of the subscription year. Adding new members partway through the year follows the same rule of an immediate, prorated charge.

**Later in the year: an employee leaves.** The company removes that person from the Team plan. No credit or refund is issued at that moment. The departed member's seat becomes available, and the company can assign it to another team member.

The two charges in this example add up to $6,016.44 before taxes.